**What to send the AWS team from claude.ai**

*I run our Claude Enterprise organization. The cloud team wants "the compartment IDs" for an AWS KMS key policy, plural. What do I send them, and where is it?*

Send a single value, because a Claude Enterprise organization has one compartment ID for the whole organization. In claude.ai, open **Organization settings** and go to the Data and privacy page at https://claude.ai/admin-settings/data-privacy-controls. Find your key in the **Encryption keys** section and copy the compartment ID from it.

Your cloud team uses that value in place of `<COMPARTMENT_UUID>` in the `AllowAnthropicCMEKCrypto` statement, which lets Anthropic encrypt and decrypt with your customer-managed encryption key (CMEK). The same statement also takes your Anthropic organization ID in place of `<ORGANIZATION_UUID>`.